**Q: Am I stuck lowering my request's settings to whatever the weakest Claude backup model accepts? The retry 400s on one field.**

Usually not, because the change can go on the fallback entry instead. With client-side fallback, the beta SDK middleware that retries refused requests on models you list, each retry carries the original settings. Find the field that the 400 error names, then set it on that model's entry. Another value replaces the original for the retry, and `null` removes the field.

Streaming limits this. In a stream, the TypeScript, C#, Java and Ruby SDKs take only `model` and `speed` from an entry. For any other field in those SDKs, set the value on the request itself or turn streaming off for that request.